**Aliases in Claude apps gateway sessions**

Hana does support for developers at a shipping firm whose Claude Code sessions run through the Claude apps gateway. A ticket says that `/model opus` gives a different Opus version at work than on the reporter's personal setup, even though both installs are the same recent release. Hana's first idea is to reinstall.

The cause is how aliases work in these sessions. An alias such as `opus` or `sonnet` is a short name that Claude Code resolves to a model version. In v2.1.352, `opus` and `sonnet` in Claude apps gateway sessions changed to resolve to versions that the gateway sets. The later move to Opus 5.6 and Sonnet 5.6 in v2.1.354 reached gateway sessions only after the gateway offered those models.

Hana has the developer run `/status` to confirm the current model and then checks which versions the gateway sets.